"Where do we start testing?" asks a developer at a furniture marketplace, who has a shopping assistant and one week before a review. A colleague adds that the assistant once described a sofa's fabric that the listing never gave.

Anthropic's guide to the anatomy of effective commerce agents (September 2026) has a category of eval cases called core requests. These make up the bulk of traffic, so a failure there affects most sessions. They include simple lookups, multi-constraint requests, product and plan questions, and multi-intent messages.

The sofa problem falls under the questions. For those, the guide says to check two things: that every price, availability, and attribute traces back to returned data, and that the agent says when data is missing rather than inventing it. A case where the listing lacks a fabric field should therefore pass only when the assistant reports the gap.